To see what an accelerated design or prediction kit would start on a given machine, most kits provide a dry run, `bash run.sh check`. It is useful when a tool from the accelerated release exits with code 3 after printing `NOT ACTIVE`, the signal that its mode cannot start there. Because no kit quietly substitutes the unmodified tool, the user has to act: read the reason given on that line and fix it, or pick a different mode and apply the same mode to the controls. This advice comes from the troubleshooting table of Binder Gauntlet, the miniprotein binder guide in anthropics/life-sciences.